# Pre-launch checklist for prompt caching

Run through these checks before shipping a Claude Messages API integration that relies on prompt caching, the reuse of an already processed prompt prefix.

1. **Caching is switched on.** Every active Claude model supports it. Confirm that the request has either `"cache_control": {"type": "ephemeral"}` at the top level of the body (automatic caching, the easiest route) or at least one `cache_control` breakpoint on a content block (explicit caching). This Python SDK request uses the explicit form:

```python
response = client.messages.create(
    model="claude-opus-5-6",
    max_tokens=1024,
    system=[
        {
            "type": "text",
            "text": style_guide,
            "cache_control": {"type": "ephemeral"},
        }
    ],
    messages=[{"role": "user", "content": draft}],
)
print(response.usage.model_dump_json())
```

2. **The marker sits on stable content.** Writes occur only at the marked block. Above, `style_guide` is the same in every request and `draft` varies, so the breakpoint comes before the draft. Marking the draft would write a new entry per request and never hit. One breakpoint at the end of the static content usually suffices.

3. **Settings hold steady.** Tool use, vision and thinking all work with caching. The cache breaks, though, if tool use settings are modified or a prompt changes between having images and having none. A different thinking mode or extended-mode budget invalidates cached message prefixes and may invalidate cached system prompts and tools too, since the thinking configuration is rendered into the prompt. A new `output_config.effort` value can have that effect as well.

4. **Hits are visible.** Watch `cache_read_input_tokens` (retrieved from cache) and `cache_creation_input_tokens` (newly written). As a reference point, a 50-token question on a cached 200k-token document reports 200,000 read, 0 created and 50 in `input_tokens`, or 200,050 overall.